`gcp_project_not_verified` is listed in the Claude API beta reference under HTTP status 400. The code means the organization has not proved that it owns the Google Cloud project holding the key or bucket, and the message names the field concerned. A `BetaGCPProjectNotVerifiedErrorDetails` object supplies the details:

```json
{"error_code": "gcp_project_not_verified"}
```